**The rule I was handed says "auto-approve when the employee asks for less than $200 extra." How do I express that against the Spend Limits API?**

That rule can't be written as stated, because a Claude Enterprise spend limit increase request carries no requested amount. The member clicks **Request more usage** in claude.ai, and the admin picks the new limit. You pass it as `amount`, a string in minor currency units (cents for USD), when calling `POST /v1/organizations/spend_limit_increase_requests/{id}/approve`.

A workable policy keys on the member's current limit instead: for example, auto-approve when it is below a threshold and send larger caps to manual review. With the Python SDK and an Enterprise Admin API key holding `write:spend_limits`, this sets the new limit to $750.00:

```python
import anthropic

client = anthropic.Anthropic()

client.beta.organization.spend_limits.increase_requests.approve(
    "slir_01AbCdEfGhIjKlMnOpQrSt", amount="75000"
)
```